One weekend was all it took a developer tool company to move its production site to Claude, and quality was the stated basis for the switch. The company was Augment Code, and the account comes from its co-founder Scott Dietzen in an Anthropic customer case study. In Dietzen's opinion, Claude Sonnet "has abilities beyond other code models."